**Planning table: where each new feature touches the async tool loop**

The sample Python loop for async tools on the Claude Messages API runs slow tool calls in the background and sends their results later. It is short by design. Use this table to assign work before extending it. `take_finished` waits for and collects results, and `add_results` writes them into `messages`.

| Feature to add | What the sample does | What to change |
| --- | --- | --- |
| Progress updates | `take_finished` handles only calls that finish | Make `take_finished` handle and collect new output, then make `add_results` follow the rules for a response left out of `messages` |
| A second user message | Sends one at the start, and `add_results` rebuilds the last message, expecting only results | Store the user's text apart from the results, and have `add_results` build each `user` message |
| Answering the user promptly | Waits while it holds a wait call, and after Claude ends its turn with a call running | End both waits when the user sends a message |

The sample has further gaps outside this table: recovery after the SDK's retries run out, cases for server tools, the MCP connector and programmatic tool calling, and the `thinking` parameter and `fallbacks`.

Changing languages doesn't shrink the plan. The tutorial "Build an async tool loop" provides a similar program in Python, TypeScript, C#, Go, Java, PHP, Ruby and Rust, and it leaves out the same things. Its five parts belong in one file, in order. A Rust team adds `?sdk_languages=rust` to the tutorial's URL, and a Go team adds `?sdk_languages=go`.